**A cloud login that needs a browser**

Nadia is a DevOps engineer who begins each day by signing in to AWS through single sign-on in a browser window. She asked Claude, in a Claude Code cloud session, to do the same before inspecting some infrastructure, and the sign-in couldn't be completed.

Interactive authentication such as AWS SSO is not supported in Claude Code cloud sessions. SSO requires a browser-based login, and that login can't run in a cloud session. Her own sign-in doesn't carry over either.

For services that accept an API key or token, an Anthropic-hosted environment offers network secrets: she adds the key once on the environment, and the agent proxy attaches it to requests for the hosts she lists. A key the agent proxy can't attach stays in an environment variable, readable by anyone who uses the environment.